A slow custom tool in Claude Managed Agents meets two limits when the SDK executes it for you in Python, TypeScript or Go. First, the call has a window of 325 seconds. Second, other calls wait behind it, because execution is serial. Both limits come from the session tool runner. Go developers adjust the time limit with `ToolTimeout`. For the queueing, where async tools or subagents are in play and the tools are able to overlap, the setting to increase is `max_concurrent_calls`.